Buyer's counsel needs to be able to locate the document behind each contract listed on a material contracts disclosure schedule. To make that possible, each entry carries a cite to the VDR, the virtual data room. Confirming that no entry lacks its VDR cite is one of the checks to complete before delivery under the cross-check of the `material-contract-schedule` skill, found in the corporate-legal plugin of the GitHub repository anthropics/claude-for-legal.